`is_enabled` is a read-only boolean on the spend limit object in the Claude API (beta). It is `false` in one situation: the limit is an `organization` limit and extra usage is switched off for that organization. The limit's `amount` is kept during that time and applies again once extra usage is switched back on. Every other limit always reports `is_enabled` as `true`.